**A reading list for OpenTelemetry on Claude Platform**

*How many docs pages do I need to bookmark for OpenTelemetry with Claude?*

Five, all under `https://platform.claude.com/docs/en/`:

- The overview, `manage-claude/opentelemetry.md`, compares what SDK tracing and API tracing cover.
- The SDK tracing page, `manage-claude/opentelemetry/sdk.md`, handles installation and tracer provider setup.
- The API tracing page, `manage-claude/opentelemetry/api.md`, explains how to add a destination.
- The telemetry destinations API reference, `api/beta/organization/telemetry_destinations.md`, lists the requests and response fields.
- The span reference, `api/opentelemetry/spans.md`, gives span names and attributes.

The first three sit under `manage-claude`, while the two references sit under `api`, with the destinations reference on a beta path.